# Decision guide: how a release of anthropic-sdk-typescript reaches npm

The GitHub repository anthropics/anthropic-sdk-typescript holds the Anthropic SDK for TypeScript. Its CONTRIBUTING.md describes an automatic publishing route, a manual one, and one that must not be used. These questions sort a situation into the right route.

**Did the change go through the automated release PR pipeline?** If so, it should publish to npm automatically.

**Was the change made outside that pipeline?** In that case a manual release may be wanted. A manual release means running the `Create releases` GitHub action by hand; its workflow file is `create-releases.yml`.

**Which package is being released?** The action takes the path of the package to publish. Two example paths are `.` and `packages/vertex-sdk`.

**Is the secret in place?** Running the action requires an organization or repository secret to be set up.

**Is publishing from a laptop or workstation an acceptable shortcut?** It is not. The instruction reads: "Don't publish from your own machine." The repository's `bin/publish-npm` is only for the `Create releases` workflow, and that restriction holds even when an `NPM_TOKEN` is set in the environment.

A maintainer holding an unreleased change in `packages/vertex-sdk` that bypassed the pipeline would therefore run `Create releases` on GitHub with that path, after confirming that the secret exists, and would leave `bin/publish-npm` to the workflow.